"Features of Claude" is the sixth module in the Claude Academy course "Claude with Google Cloud's Vertex AI". It has one lesson each on extended thinking, image support and citations. Prompt caching takes up three lessons: Prompt caching, Rules of prompt caching, and Prompt caching in action. The module ends with a quiz on features of Claude.